List Review Notices is an endpoint of Anthropic's beta Compliance API, called with a GET request:

```
GET /v1/compliance/review/notices
```

It lists the notices that Anthropic has issued to the organizations that the calling API key can reach. Results come back newest first by default. Each notice has a `case_ids` field, and the endpoint returns a notice only if the API key can read every case named there.